**Q: I've created my Zoom embedded client, but I'm not sure what to hand it during setup. What options does the Zoom plugin's sample pass before joining?**

The example in the Zoom plugin's "Custom Meeting UI (Web)" guide, in the anthropics/knowledge-work-plugins repository, passes four options to `client.init` on the Meeting SDK Component View client:

```javascript
await client.init({
  zoomAppRoot: document.getElementById('meetingSDKElement'),
  language: 'en-US',
  patchJsMedia: true,
  leaveOnPageUnload: true,
});
```

Here `zoomAppRoot` is set to the page element whose id is `meetingSDKElement`, in line with the guide's instruction to initialize with a real DOM container. The `language` option is `'en-US'`, while `patchJsMedia` and `leaveOnPageUnload` are both `true`. The example awaits this call and only then calls `client.join`.